**I'm pretty new to this and a teammate mentioned the Novu plugin in the Claude marketplace. I had the impression it only helps you fire off notifications, and everything else like subscribers or an inbox in the app you do on your own. Is that about right?**

That undersells it. Triggering notifications is one of the skills in the Novu plugin, which the Claude marketplace lists for building multi-channel notifications with Novu, but it is not the only one. The plugin's skills also cover designing notification workflows and authoring the step content that goes in the Novu Dashboard. Both of the things you thought were left to you are covered too: there are skills for managing subscribers and their preferences, and for adding Novu's in-app Inbox to your application.